**Briefing: Claude Security as a Claude Code plugin (July 22, 2026)**

**What was announced.** Anthropic's changelog entry of Jul 22, 2026, titled "Vulnerability scanning in Claude Code", announced that Claude Security now ran inside Claude Code as a plugin. The entry carried a Beta label. It described the plugin as one that finds vulnerabilities, verifies them, and then drafts patches for the user to apply. A vulnerability here means a security weakness in code, and a patch is a set of code changes meant to fix it.

**Who can use it.** The beta is open to all Claude Code users. It covers three places where Claude Code runs:

- the terminal
- the VS Code extension
- the desktop app

**How to turn it on.** Two commands are involved. The `/plugin` command is the route for installing the plugin, which is named `claude-security` and comes from the official Anthropic marketplace. Once it is installed, the user runs `/claude-security`. The plugin's name and the command that runs it differ only by the leading slash.

**Usage.** Every scan made with the Claude Security plugin counts toward the user's usage, so a person who scans often during the beta draws on that usage each time.